**Which Activity Feed events cover the life of a Slack channel in Claude Tag, from setup to removal?**

Four events do, and they apply to Slack workspaces as well as channels. In their names, "agent" stands for the channel or workspace.

| Event | Meaning |
| --- | --- |
| `ccr_agent_created` | It was set up |
| `ccr_agent_slack_binding_created` | It was set up and tied to its Slack IDs |
| `ccr_agent_updated` | One of its settings changed |
| `ccr_agent_deleted` | It was removed |

The feed records these while the Compliance API is on for your organization. They cover changes made in claude.ai and changes made through the Claude Tag API, a beta available only to Claude Enterprise organizations.